Extra complexity can affect model performance, while an unprotected prompt carries a risk of revealing sensitive information. A developer building on Claude has to balance these two considerations against each other. According to the evaluation set in the Claude Cookbook RAG (retrieval augmented generation) guide published July 2, 2024, that balance is what determines whether to protect against prompt leaks.